A developer writing a Python tool that summarizes maintenance tickets wants it to call Claude through Azure using a company identity, with no secret key pasted into the configuration.

Anthropic's Python SDK handles this for Claude in Microsoft Foundry with a Microsoft Entra ID token provider. Once Entra ID authentication is enabled on the Foundry resource, `get_bearer_token_provider` from `azure.identity` builds the provider, and the `AnthropicFoundry` client receives it as `azure_ad_token_provider`:

```python
from anthropic import AnthropicFoundry
from azure.identity import DefaultAzureCredential, get_bearer_token_provider

token_provider = get_bearer_token_provider(
    DefaultAzureCredential(), "https://ai.azure.com/.default"
)

client = AnthropicFoundry(
    resource="example-resource",
    azure_ad_token_provider=token_provider,
)

message = client.messages.create(
    model="claude-opus-5-6",
    max_tokens=1024,
    messages=[{"role": "user", "content": "Hello!"}],
)
print(message.content)
```

The developer swaps `example-resource` for the real resource name. If the Claude Opus 5.6 deployment was given a custom name, that name goes in `model` instead of `claude-opus-5-6`.